**I'm new to self-hosted Claude Managed Agents. My agent's shell commands need to call an authenticated service, but I'd rather the token never sit inside the sandbox. Is there a way?**

Use an environment variable credential. The sandbox holds just a placeholder where the secret would be, and the agent's commands use that placeholder when they call the service. On the way out, the egress gateway (`cma-egress`, a proxy between your sandboxes and the internet) puts the real value into the request. It does so for requests to the hosts that the credential lists.

Your server accepts this kind of credential only when the gateway is on, so turn it on before you create one.